A platform engineer installs Claude Code by hand on a fleet of Linux build servers, and developers connect to them from Claude Desktop over SSH. In December 2026, a few developers whose laptops had just updated reported that they could not reach their remote sessions.

The versions were the thing to check. Claude Desktop v19.9903.1 (2026-12-10) bundled Claude Code 2.1.345 and required that version on SSH hosts. Administrators had to add 2.1.345 before computers updated if they did any of the following:

- installed Claude Code on SSH hosts themselves
- served it from their own mirror
- started their own copy through a launcher

Otherwise, updated computers might not reach SSH sessions there. The engineer's fix was to add 2.1.345 to the servers. Later releases raised the requirement: v19.28495.1 (2026-12-15) needed Claude Code 2.1.347, and v20.24353.0 (2027-01-05) needed 2.1.359.